Needing a Mythos model or needing Managed Agents points to different AWS offerings when the goal is to add system instructions partway through a session, the feature called mid-conversation system messages. For `role: "system"` messages on Claude Mythos 5.1 or Claude Mythos 5.2, Amazon Bedrock (bedrock-runtime) lists both, for the Messages API alone and only via InvokeModel. For `system.message` events in Managed Agents alongside the Messages API, on a list that contains no Mythos model, the offering is Claude Platform on AWS.